New escalation wording needs to reach Claude before the holiday rush at a parcel locker network. A developer pushes the text from a command-line tool, and the push for the incident responders' setup is rejected:

```text
bundle_id: the on-call bundle is edited in claude.ai
```

This is the Claude Tag API (beta, available to Claude Enterprise organizations only) answering with status `400` and code `bundle_on_call`. The targeted Bundle belongs to the organization's on-call setup, and changes to that Bundle are made in claude.ai. Trimming the request doesn't help, because the API refuses even a request that would change nothing. The developer opens claude.ai, enters the new wording there, and has the tool skip that Bundle when it sees `bundle_on_call` in `error.details.error_code`.